# Decision Guide: What Is the Lowest Anthropic.Aws Version My C# Project Needs?

A team using Anthropic.Aws, the AWS package of the Anthropic C# SDK, can work out its version floor by matching each requirement to the release that introduced it. Answer the questions below and keep the highest version that comes up.

**Does the client need Workload Identity Federation, interactive OAuth, or auth profiles?**
All three were added to the client together in 0.3.0, released 2026-05-05. Needing any one of them sets the floor at 0.3.0.

**Will the application call `claude-fable-5` or `claude-mythos-5`?**
Support for both models shipped in 0.5.0 on 2026-06-09. The same release added support for server-side fallbacks on refusal, meaning fallbacks handled on the provider's side rather than in the application.

**Does the API provider lack support for server-side fallbacks?**
Version 0.5.0 also covered that case. It added client-side fallbacks middleware, intended for API providers that do not support the server-side kind. The floor is 0.5.0 whichever style of fallback applies.

**Is API version 2026-10-21 required?**
Support for that new API version came with 1.0.0, released on 2026-10-21. The change was flagged as breaking, so choosing 1.0.0 means planning for a breaking upgrade.

## Two examples

A service that uses auth profiles and calls `claude-fable-5` gets the answers 0.3.0 and 0.5.0. Its floor is 0.5.0.

A second service wants the client-side fallbacks middleware and also needs API version 2026-10-21. The answers are 0.5.0 and 1.0.0, so it needs 1.0.0 and accepts the breaking change listed for that release.